Is there some way to work with my Carta CRM by just chatting with Claude instead of clicking through screens? I thought I saw something like that in a plugin list, but I can't remember what it was called.

You are probably thinking of Carta CRM, a plugin listed in the Claude marketplace on claude.com. Its purpose is to let you manage the Carta CRM conversationally, meaning that you state what you want in ordinary language. The plugin does this work through the Carta CRM MCP Server, which is the server that the marketplace listing names as its route to the CRM. The listing is at claude.com/marketplace/plugins/carta-crm, and it also carries a link for viewing the plugin's source.